At a ceramics factory, quality engineer Samir suspects that a few odd kiln readings are skewing his defect trend. He needs to test that suspicion, double-check the write-up before it goes to the plant manager, and give supervisors a page they can filter.

Anthropic's Data Analyst plugin (anthropics/knowledge-work-plugins) includes three skills, or packaged areas of expertise, that apply. `statistical-analysis` covers descriptive statistics, trend analysis, outlier detection and hypothesis testing, so the odd readings and the trend both fall within it. `data-validation` covers pre-delivery QA (quality assurance), sanity checks and documentation standards, which fits the review before the plant manager reads anything. `interactive-dashboard-builder` covers HTML/JS dashboard construction with Chart.js, filters and styling, and that is the skill relevant to the supervisors' page.